Concurrency has a default treatment and an exception in a measured latency search, where many latency changes to a Claude API workload are compared on an eval. By default, total concurrency is chosen before the first comparison and does not change for the whole search. The exception applies when concurrency, or the number of items per request, is itself the lever under test. In that case the whole job is timed at production's concurrency instead.